Planning one coastal passage in a sailing app meant a long chain of lookups: tide tables, wind forecasts, marina berths and fuel docks. Each lookup was a tool that Claude called, so the app's performance depended heavily on how well tool use ran. In February 2025 the developer was considering merging several lookups into one oversized function just to lighten the exchange.

A platform change addressed tool-heavy apps like this one. On February 24, 2025, Anthropic released a token-efficient tool use implementation, which improved overall performance when using tools with Claude. The release arrived the same day as Claude Sonnet 3.7. For the sailing app, the sensible step was to re-measure a typical passage plan after that date and only then decide whether the tool definitions still needed restructuring.